**When the pitch-deck skill says a slide has been validated, what was actually looked at?**

In Phase 4 of the pitch-deck skill in Anthropic's anthropics/financial-services repository, Claude is told to check each slide image against a list. Text must be readable against the background. Tables must be real objects with aligned columns, with no `|` or tab separators creating fake ones. Charts and tables should fill their designated areas, bullet formatting should be consistent within sections, and font sizes should match across boxes at the same level. Nothing may extend beyond the slide boundaries. No placeholder formatting may remain, meaning no large colored boxes with data dumped in. Finally, the same metrics and figures must be identical on every slide where they appear.